# Hooks in the Claude Agent SDK for Python

A hook is a Python function that runs at a specific point of the Claude agent loop. Its caller is the Claude Code application, not Claude the model. Hooks can therefore supply deterministic processing, and they can also give Claude automated feedback.

**The callback.** A hook is an async function with three parameters: `input_data`, `tool_use_id` and `context`. For the `PreToolUse` event, `input_data["tool_name"]` names the tool being called and `input_data["tool_input"]` holds its arguments. With the Bash tool, the command line comes from `tool_input.get("command", "")`.

**The return value.** To block the call, a `PreToolUse` hook returns a `hookSpecificOutput` dict whose `permissionDecision` is `"deny"`, along with the event name and a reason. When it doesn't block the call, it returns `{}`.

**The registration.** `ClaudeAgentOptions` has a `hooks` option, a dict from an event name to a list of `HookMatcher` objects. Each one pairs a `matcher`, such as `"Bash"`, with a list of callbacks. The options go to `ClaudeSDKClient`, which enables hooks, unlike `query()`.

```python
from claude_agent_sdk import ClaudeAgentOptions, ClaudeSDKClient, HookMatcher

async def check_bash_command(input_data, tool_use_id, context):
    tool_name = input_data["tool_name"]
    tool_input = input_data["tool_input"]
    if tool_name != "Bash":
        return {}
    if "foo.sh" in tool_input.get("command", ""):
        return {
            "hookSpecificOutput": {
                "hookEventName": "PreToolUse",
                "permissionDecision": "deny",
                "permissionDecisionReason": "Command contains invalid pattern: foo.sh",
            }
        }
    return {}

options = ClaudeAgentOptions(
    hooks={
        "PreToolUse": [
            HookMatcher(matcher="Bash", hooks=[check_bash_command]),
        ],
    }
)

async with ClaudeSDKClient(options=options) as client:
    await client.query("Run the bash command: ./foo.sh --help")
    async for msg in client.receive_response():
        print(msg)
```

Two paths in this callback return the empty dict: one for tools other than Bash and one for commands that lack the pattern.